`mcp_servers` is the parameter of `client.beta.agents.create` where a Claude Managed Agents agent declares the MCP (Model Context Protocol) servers it connects to. In the Python SDK it is a list, and a URL-based entry carries `type`, `name` and `url`. The agent here also lists an `mcp_toolset` that refers to the server by name.

```python
agent = client.beta.agents.create(
    name="MCP Agent",
    model="claude-opus-5-6",
    mcp_servers=[
        {"type": "url", "name": "my-tools", "url": "https://my-mcp-server.example.com/sse"},
    ],
    tools=[{"type": "mcp_toolset", "mcp_server_name": "my-tools"}],
)
```